The ICD-10-CM Coding Skill, which turns clinical notes into diagnosis codes for claims, belongs to the Claude for Healthcare plugin. The plugin bundles an ICD-10 Codes connector that supplies the skill's code lookup tools out of the box. Claude for Healthcare is experimental and provided as-is for evaluation against test/sandbox systems. It is not validated for clinical use, it is not a medical device, and it should not drive patient-care or coverage decisions without qualified human review.